**A parser that expects one shape**

Lucas builds a research assistant that acts as a Model Context Protocol (MCP) client. After he declared `io.modelcontextprotocol/tasks`, his parser began crashing on some `tools/call` responses while handling others fine.

The cause lies in the MCP Tasks extension, SEP-2663 (created 2026-04-27). A client that has negotiated it MUST be prepared for either `CallToolResult`, the ordinary finished result, or `CreateTaskResult`, a handle to poll, on any supported request it issues. The server chooses per request, so Lucas needs both branches on every `tools/call`; a `resultType` of `"task"` marks the handle.

A second rule applies to other methods. If `CreateTaskResult` arrives for an unsupported request type, the client MUST interpret it as an invalid response. SEP-2663 lists only `tools/call` as supported. It is a Final historical record, so the current MCP specification has the last word.